**Q: I'm building a tool on the Compliance API that reads projects and files and sometimes removes them. Which permissions should its key have?**

Give it a Compliance Access Key, the key type created in claude.ai, with two scopes. For reading, `read:compliance_user_data` covers seven endpoint families: chats, files, projects, project attachments, sessions, users, and group members. Projects and files are both on that list. The read scope isn't what authorizes removal, though: deletes on content endpoints need `delete:compliance_user_data` on the Compliance Access Key as well. A tool that only reads can do with `read:compliance_user_data`, while yours needs both scopes because it also deletes.